**I heard Workato's customers built around 800 MCP servers in under a year. True?**

That's correct. Anthropic's case study on Workato reports that customers created over 800 custom MCP servers in eight months. MCP servers are the connections that let an AI agent such as Claude reach a company's business systems and data. More than 150 of those servers were created in the last month of that period alone. The case study says customer adoption accelerated rapidly and reads the late surge as evidence of growing enterprise demand for connecting AI to business systems.